When a smart-home support bot answers slowly, its on-call engineer sees only what the application itself recorded. She wants traces from the Claude side delivered to the team's monitoring system as well.

OpenTelemetry API spans (beta) do this. They cover the Messages API and Managed Agents and are sent to destinations that the team registers. On the first-party Claude API, a destination is added through the Admin API or the Console. On Claude Platform on AWS, it is added through Amazon's gateway with SigV4 and IAM, or through the Console.

Those two platforms are the only ones with API spans. If the bot runs on Amazon Bedrock, Vertex AI or Microsoft Foundry, the available tracing is OpenTelemetry SDK spans (also beta), which the SDKs emit within the application.